**Q: How long should a tool description for Claude be? I try to keep mine to one tight line.**

One line is shorter than recommended. Anthropic's guide to defining tools recommends at least three or four sentences per description, and that applies when you describe the tools on an MCP (Model Context Protocol) server.

A description has to say what the tool does, when to use it, and what it can't do, because Claude never sees the tool's code. "Find rooms that are available for one hour and seat enough people" handles only the first. Add sentences saying to call it before `book_room`, not to use it to see who booked a room, and that it returns no equipment details, and you have four.